Someone who wants the same work done regularly can state the result and skip configuring the schedule, for example: "I want to start every Monday knowing what changed in the pipeline and what needs a decision." In Claude Cowork, Claude converts such a request into a recurring task. The procedure itself can be saved as a skill, meaning a method Claude has been taught, and scheduled to run on its own through already connected tools. Anthropic's July 16, 2026 article on Claude Fable 5 labels describing repeated work by its outcome as delegating the timing.